Does your chat product depend on the model revisiting earlier replies? That question decides how to handle a prompt carried over from Claude Opus 5.5 to Claude Fable 5.2. When the answer is yes, the prompt should not contain the sentences that declare a previous answer finished and steer thinking to the latest message. When it is no, verify through testing that Claude Fable 5.2 continues to flag its own errors before keeping them. The sentences in question are known as the "treat that answer as done" lines.